**The `javascript_exec` browser action**

`javascript_exec` runs JavaScript in the page context and returns the value of the last expression. It is part of the Claude Messages API browser toolset, and its input, `BrowserJavaScriptExecInput`, holds the code in a string field named `text`. The code has access to the DOM, `window` and page variables. Write the expression to be evaluated, and do not use `return`.

```json
{ "text": "1 + 1" }
```

Here the last expression is `1 + 1`, and its value is what the action returns.